**Seeing and adding collaborators on a Zoom Docs file**

Finding out who collaborates on a Zoom Docs file and adding more collaborators both go through a single path, with the HTTP method deciding the action. GET returns the list, and POST adds to it:

```
GET https://api.zoom.us/v2/docs/files/{fileId}/collaborators
POST https://api.zoom.us/v2/docs/files/{fileId}/collaborators
```

According to the Zoom Docs API inventory in the Zoom plugin from Anthropic's knowledge-work-plugins repository, the listing call has the operation ID `ListCollaborators` and the adding call has the operation ID `AddCollaborators`.